Claude Code gives no warning when its usage isn't being tagged, which happens whenever no project is set. There's no project picker, so under Claude's project tags beta (Enterprise plans) users copy the ID after `/project/` in the project URL, stopping at any question mark, and add it to a settings file as `attributionProject`:

```json
{ "attributionProject": "PROJECT_ID" }
```

Using `~/.claude/settings.json` covers all repositories. A repository's `.claude/settings.json` works once the folder is trusted at Claude Code's prompt. Invalid JSON, even one stray comma, can break Claude Code on that machine.